Over a year, Lucía, a freelance-turned-staff translator, uploaded dozens of glossaries and manuscripts to her own Claude account. Now that her agency has a Claude Team plan on the same email address, she intends to close the old account and assumes the offered copy will be a full backup.

It won't be. When she picks "Start fresh" (Settings > Account > Close your personal account, from her organization account) and then "Download your data," the copy contains her chats, projects, and memory. The original files she uploaded aren't included.

Since the personal account closes, its data will be deleted per Anthropic's data retention practices, and none of this can be undone, Lucía should make sure she has her glossaries and manuscripts saved elsewhere before she confirms.